**`POST /v1/organizations/plugins/{plugin_id}/versions` with scanning on**

`POST /v1/organizations/plugins/{plugin_id}/versions` uploads a new plugin version in the Claude Enterprise Plugins API, and that version never waits for its content scan. The scan runs in the background, and you read the version for its result. If the upload becomes the served version while scanning is on, members lose the plugin until `content_scan` reads `completed` with `pass` or `warn`. No earlier version fills in. Pinning the plugin beforehand keeps members on the current version during the scan, but a pin cannot be undone.